**Design note: handling tokens for Claude Code routine triggers**

*Context.* An internal tool starts three Claude Code routines over HTTP. A routine is a saved prompt with repositories and connectors, and the experimental endpoint `POST https://api.anthropic.com/v1/claude_code/routines/{routine_id}/fire` starts a run. The owning claude.ai account must be on a Pro, Max, Ultra, Team, or Enterprise plan with Claude Code on the web enabled.

*Decision 1: a plain HTTP client.* The endpoint is not in the SDK, and its token model differs from Claude Platform authentication. The tool sends the request directly, as CI jobs and alerting webhooks typically do.

*Decision 2: one secret per routine.* Each bearer token (prefixed `sk-ant-oat01-`) is scoped to a single routine, so the tool stores three URL and token pairs. A leaked token lets its holder trigger that one routine and nothing more: it gives no read access, no reach into other routines, and no access to account data.

*Decision 3: rotation is manual.* There is no public API for token management. A person generates or revokes a token in the routine's API trigger settings at claude.ai/code/routines. Generating a new token revokes the previous one, so the old and new values do not overlap and the stored secret must be updated at the same time.

*Decision 4: separate alerts for separate failures.*

| Status | Error type | Meaning |
| --- | --- | --- |
| 401 | `authentication_error` | No bearer token was sent, or it does not match this routine. |
| 403 | `permission_error` | The account or organization has no access to the endpoint. |
| 404 | `not_found_error` | The routine does not exist. |

Pairing one routine's token with another routine's URL is a token mismatch, which falls under 401.